When a project ends and its workspace is no longer needed, a script will not find `delete` or `remove` among the workspace methods of the Claude Admin API. The SDK's set for `/v1/organizations/workspaces` covers creating, retrieving, listing and updating workspaces, plus one method for taking a workspace out of use. That method is `archive`, available as `ant beta:organization:workspaces archive` in the `ant` CLI and `client.beta.organization.workspaces.archive` in Python.